A recruiting coordinator wants to capture how her team works in Claude Cowork, but her draft plan lists fourteen tasks and she hasn't started any of them.

What she is aiming for is a custom plugin, a packaged set of skills built around a job, and most teams that build one start small. The usual path is one skill, meaning one playbook, for the most repetitive task. For her team that might be writing up interview feedback. Then comes another skill for the next task.

By the time the package has three or four skills and the connectors that matter, it is a plugin worth sharing. She can therefore pick a single task from her list now and build on it by working with Cowork.